# Worked example: spinner tips that keep coming back in Claude Code

While Claude works, Claude Code prints a one-line tip beneath the spinner, such as "Use /config to change your default permission mode (including Plan Mode)". A developer named Priya wants these tips gone, so she edits her user settings file, `~/.claude/settings.json`:

```json
{
  "spinnerTipsEnabled": false
}
```

The tips stop in all her projects, because no higher-precedence source sets the key.

**Step 1: the team turns them on.** Her team commits `"spinnerTipsEnabled": true` to `.claude/settings.json`, the shared project settings file of their `api/` repository. Shared project settings rank above user settings, so Claude Code uses the project's value. Priya sees tips again in `api/`, while her other projects stay quiet.

**Step 2: she restores her preference.** Priya leaves the team's file alone and adds the key to `.claude/settings.local.json` inside `api/`:

```json
{
  "spinnerTipsEnabled": false
}
```

This file holds project local settings, which rank above shared project settings and affect only her. Her sessions in `api/` lose the tips, and her teammates' sessions are unchanged. Since she created the file by hand, she adds it to `.gitignore` herself.

**Step 3: the organization turns them on.** Later, her organization's managed settings set `spinnerTipsEnabled` to `true`. That value beats her user file, the project file, her local file, and even the `--settings` flag. Nothing she writes in those places will hide the tips. She runs `/status` to see which managed source applies and asks her administrator to change the managed value.